# How to pin the SSH program on Windows in Claude Desktop on 3P

These steps make Code sessions in Claude Desktop on 3P use a specific OpenSSH client on Windows devices. They rely on two managed-configuration keys: `sshClientPath`, the path of the `ssh` program, and `sshTransport`, the connection engine.

1. **Check the client.** Every platform needs OpenSSH 7.6 or newer. On Windows the program has to be an `.exe`, normally Microsoft OpenSSH 9.4 or newer. On a device that lacks it, the app's built-in SSH library makes the connection when `sshTransport` is `auto` or not set.
2. **Set `sshTransport` to `system-openssh`.** Your client's support for Kerberos, certificates and `ssh_config` then applies. If you leave `sshClientPath` unset and Windows has no usable client, the app still turns to its built-in library.
3. **Write the path.** It is an absolute path. Under `system-openssh`, a Windows path may also begin with `%LOCALAPPDATA%\`. Device management has to set that form as a plain string, and organizations on the Admin Console cannot use it. Whichever location you pick, users must not be able to write to it.
4. **Put the key where configuration comes from.** If a bootstrap server or the Admin Console delivers your configuration, set `sshClientPath` there as well. A value in the MDM profile alone has no effect.
5. **Plan for consent.** A value from a bootstrap server takes effect only once the user approves it, unless machine-scoped device management set that server's address. The `trustBootstrapDelivery` key overrides this default. Values from an MDM profile, the local configuration file or the Enterprise Admin Console apply without approval.